Working out a growth or marketing strategy, settling positioning, messaging and pricing, studying the market and competitors, and researching potential customers are all jobs that Claude can pass to an AI growth agent. A user might, for example, ask in Claude for competitor research and have that agent take it on. The handoff runs through the Revnu connector in the Claude marketplace, and the agent receiving the work is Revnu.